Two modules share one PHP codebase at a car-rental company: one answers damage-report questions and the other writes vehicle listings. The listings team has built its own OpenTelemetry tracer provider, the object that hands out tracers and sends finished spans onward, and wants its Claude calls to use exactly that one.

The Anthropic PHP SDK lets a client be pointed at a specific provider. It goes under the `tracerProvider` key of the `openTelemetry` array passed to the constructor:

```php
use Anthropic\Client;

$client = new Client(
    openTelemetry: ['tracerProvider' => $tracerProvider],
);
```

Here `$tracerProvider` is the `TracerProvider` that the listings team constructed. Because the choice is made in the constructor, it belongs to that client instance, and the damage-report module can build its own `Client` with different settings. The same array also accepts a `traces` key alongside `tracerProvider`.